**Q: Paying more made our Claude API workload much faster in testing. Should I just present that configuration to my team?**

Show two results next to each other whenever you have measured a lever that costs money, such as fast mode. The first is the best configuration that costs no more than you pay today. The second is the best one that fits within your cost limit. The first tells the team what the changes achieve without adding money, and the distance between the two is what the extra dollars buy. Presenting only the faster, dearer option hides what the other changes did. If a single configuration turns out to be best on both counts, say so.